On Monday morning, a furniture retailer's returns assistant stops accepting new conversations. Over the weekend a teammate tidied up what he took for old configurations, and now he asks where the undo button is.

He had called `client.beta.agents.archive` on the live agent in Claude Managed Agents (beta), which maps to this endpoint:

```
POST /v1/agents/{agent_id}/archive
```

That step can't be reversed. An agent is the saved configuration that sessions run from, and once archived it is read-only, so it can't be edited. Sessions that already existed carry on, but new sessions cannot reference it. The API has no unarchive call, because archived is the terminal state. To serve customers again, the team creates a new agent with `client.beta.agents.create` and references that agent's ID when creating sessions.